**Decision guide: where to spend on a Claude project**

These four checks draw on Anthropic's August 2026 guide to cost visibility and control in Claude.

**1. What would the work have cost without AI?**
Count resources, time, and the possibility that the project would never have been attempted. The guide says the answer is specific to the business and its needs, and no vendor can measure it.

**2. Is the task hard, or just large?**
A hard task requires judgment and reasoning. A large task is a high volume of straightforward work. Anthropic says this question can be addressed by matching the model to the work.

- *If it is hard,* be wary of the cheaper model. According to the guide, giving complex reasoning to a less expensive model often raises the cost of the finished task, since tokens go to retries and people must correct more of the output.
- *If it is just large,* be wary of the frontier model. Using one for basic document processing means paying for capabilities the task never uses.

**3. Is judgment needed only at certain points?**
If so, consider the advisor strategy on the Claude Platform. A smaller model like Sonnet runs most of the task and calls a frontier model at key moments, such as evaluating work before it ships. The advisor tool lets the smaller model consult the frontier model only when it hits a wall, and the larger model is paid for only where its judgment is applied.

**4. Can the result wait?**
If no immediate answer is needed, Anthropic recommends batch processing, which runs such jobs at half price. Overnight classification of an e-commerce catalog is its example. The batch discount stacks with prompt caching, the feature that stores content reused across requests.